Tines 3B, an enterprise AI platform powered by Claude, lets teams connect Claude to the systems and data that they rely on. Its Claude Marketplace listing names three example tasks for these connections: investigating threats, processing requests and preparing reports. The listing follows the three with "and more," so they are examples and not a complete set.